**Q: Isn't a Claude Code project just a way to run sessions in parallel? I can already do that.**

Parallelism alone isn't the point. Claude Code has several features that let more than one session work at once, including agent view and agent teams. A project (Projects is in public beta) differs in two ways. First, Claude starts the sessions and keeps track of them, so you don't launch and monitor each one. You send work to a single ongoing conversation, and Claude opens a thread, meaning a session, for each task. Second, every one of those sessions begins from the same project instructions, so a rule you state once, such as which branch to target, reaches each new thread.